**Vulnerability finding activity types**

`claude_code_security_vulnerability_updated` is the Compliance API activity type for a Claude Code Security vulnerability finding that was dismissed, restored, marked fixed or reopened. `claude_code_security_vulnerability_deleted` means a finding was permanently deleted. `claude_code_security_vulnerability_fix_session_created` means a Claude Code remediation session was created for a finding. All three are `activity_types[]` values on the endpoint that lists compliance activities, `GET /v1/compliance/activities`.

```
GET /v1/compliance/activities?activity_types[]=claude_code_security_vulnerability_updated
```